Writing an onboarding note for new teammates, the developer of a real-estate listing generator types, "Everything about our Claude calls is stored in Azure." A colleague asks whether "everything" is accurate.

It needs a correction. Their deployment of Claude in Microsoft Foundry uses the "Hosted on Azure" option, and under that option two kinds of data are stored in different places. Prompts and completions are processed on Azure infrastructure, and retained content is stored there. Operational data that contains no prompts or completions is stored on Anthropic's systems outside Azure. Examples of operational data include safety classifier scores, identifiers, and usage and billing data.

A correct note would say that the listing prompts and Claude's replies are processed on Azure, while operational records such as usage and billing data sit with Anthropic outside Azure.